**After reading one of the considerations in the Anthropic and Accenture guide, what is my team actually supposed to do?**

Each of the seven considerations in "Deploying AI from pilot to production," the guide Anthropic wrote with Accenture, closes with two things. First come "work out" questions, which are addressed to the cross-functional team. Second come the ownership decisions that a CIO or business leader makes before the program advances. The team has questions to resolve, and the leader has decisions to make ahead of the next step. Anthropic described this structure in its September 14, 2026 article introducing the guide.